# Worked Example: Refining a Min-Stack with Feedback

The Claude Cookbook evaluator-optimizer recipe (Python, December 2024) pairs a generating LLM call with an evaluating one. Its example task is this:

```python
task = """
<user input>
Implement a Stack with:
1. push(x)
2. pop()
3. getMin()
All operations should be O(1).
</user input>
"""
```

The generator prompt asks the model to complete what is in `<user input>`, to reflect on feedback from earlier generations, to put its understanding and plan in `<thoughts>`, and to put its code in `<response>`.

**Round 1.** `generate(prompt, task, context="")` assembles its prompt, calls the model through `llm_call`, and returns `(thoughts, result)` from those two tags.

```python
full_prompt = f"{prompt}\n{context}\nTask: {task}" if context else f"{prompt}\nTask: {task}"
```

With an empty context, the shorter form applies. In the published run, which does not name its model, the result was a `MinStack` class with a second list tracking minimums. Its `getMin` read:

```python
def getMin(self) -> int:
    if not self.minStack:
        return None
    return self.minStack[-1]
```

**Evaluation.** The verdict was NEEDS_IMPROVEMENT, although the evaluator called the core algorithm correct and efficient. It wanted exceptions on an empty stack, more type hints, docstrings, and handling of invalid input types.

**Round 2.** The loop built a context from every attempt stored in its `memory` list plus the newest feedback:

```python
context = "\n".join(
    ["Previous attempts:", *[f"- {m}" for m in memory], f"\nFeedback: {feedback}"]
)
```

That text was placed between the generator prompt and the task. The revised class had docstrings and `List[int]` hints, raised `IndexError` from `pop` and `getMin` on an empty stack, and checked input in `push`:

```python
if not isinstance(x, int):
    raise TypeError("Input must be an integer")
```

The published output ends after this second generation.